**What `invalid or malformed` says about a fallback credit token**

On the Claude API, `fallback_credit_token: invalid or malformed` is a 400 `invalid_request_error` reporting that the token on a retry was changed or cut off. The token comes from a refusal under fallback credit, the beta feature (`fallback-credit-2026-07-01`) that spares a developer from paying to cache a conversation twice when retrying on another model. There are two fixes: pass the token along exactly as the refusal delivered it, or leave it out of the retry.